**Two clusters on different Argo CD versions**

A film post-production house runs Argo CD 3.1 in one studio and an older version in another. Both clusters host a connection that lets Claude reach the render queue, and the engineer wants one procedure for edits and new releases.

For a Claude Enterprise MCP tunnel, the outline is the same on both: edit the values in the Argo CD Application, start a manual sync, then watch the rollout with `kubectl -n mcp-tunnel rollout status deployment/mcp-tunnel`.

The clusters differ only for a new release, where the chart is set after the upgrade's checks pass and not before. On Argo CD 3.1 or later, the chart's digest goes in `targetRevision`. On earlier versions, the engineer copies the verified chart to a registry that the company controls and that has immutable tags, then sets the chart's exact version.